**Q: For the Claude Tag credential list, I assumed I'd send `page=2`, `page=3` and so on to walk through a Bundle's credentials. Is that right?**

Not quite: `page` isn't a page number. The Claude API's beta List Bundle Credentials endpoint uses cursor pagination. Each response carries a `next_page` value, an opaque cursor that you pass back unchanged in the optional `page` query parameter of the following request. Omit `page` on the first call, since there is no earlier cursor yet.

```bash
curl "https://api.anthropic.com/v1/organizations/claude_tag/bundles/$BUNDLE_ID/credentials?page=$NEXT_PAGE" \
    -H 'anthropic-version: 2026-10-21' \
    -H 'anthropic-beta: experimental-claude-tag-2026-10-21' \
    -H "Authorization: Bearer $ANTHROPIC_API_KEY"
```

Here `$NEXT_PAGE` holds the cursor from the previous response. Stop looping once `next_page` is null, which marks the last page.